**Q: So at the most advanced level, agents hold no leftover elevated access once a task is finished?**

Correct. Advanced-tier privilege scoping in Anthropic's guide "Zero Trust for AI agents" is Just-In-Time (JIT) and Just-Enough-Administration (JEA) with automatic expiration. Permissions are granted only at the moment of need. Access is scoped to specific resources for specific durations, and it is automatically revoked after task completion or timeout. The guide says this ensures that no standing access persists beyond what is actively needed. Advanced is described as aspirational for most organizations, though it is the baseline for those with high-risk deployments or stringent regulatory requirements.